**Q: A scheduled job in my production Base44 app failed and I can't tell why. Does the Base44 plugin for Claude have anything for this?**

The `base44-troubleshooter` skill is meant for that case. As described on the Base44 listing in the Claude plugin marketplace, it troubleshoots production issues using two kinds of records: backend function logs and workflow run history. The listing says to use it when investigating app errors, when debugging function calls, and when diagnosing why a scheduled job or automation failed. A failed scheduled job is therefore one of its stated uses. It is one of five skills in the Base44 plugin, which is for building and deploying Base44 full-stack apps.